**Q: My understanding is that Claude only works with what I paste into the chat, so I'd have to collect numbers from each data vendor myself first. Right?**

No, connectors remove that step. A connector links Claude to an outside tool, and financial data providers are among the tools you can connect. With those connections enabled, Claude does its research and analysis on current data from the platforms, and you skip the manual gathering across several sources. To see what is available, open Claude's settings and browse the connector library, which lists tools from trusted financial partners. Claude Academy's financial modeling example uses S&P Global and Daloopa as its data providers.